A project coordinator at a nonprofit has been using Claude to plan a Zoom integration. Now she asks whether setting up credentials is worth the effort, and what Claude could do afterward that it can't do today.

In the Zoom Plugin for Claude, from Anthropic's knowledge-work-plugins repository, connecting the bundled MCP servers moves Claude from standalone mode, which uses only bundled skills and references, into supercharged mode. The connectors add three things. The first is live MCP tool discovery and execution against Zoom-hosted MCP servers, so Claude can find the tools those servers offer and run them. The second is real meeting-search, recording-resource, and document workflows. The third is Whiteboard-specific tool access, when applicable.

To get these, she exports bearer tokens for the connectors she needs (`zoom-mcp`, `zoom-docs-mcp`, or `zoom-whiteboard-mcp`) and then restarts Claude Code or re-enables the plugin.